A `serverUrl` entry in Claude Code's `allowedMcpServers` list is what a remote MCP server, meaning HTTP or SSE, must match to load once an allowlist is set.

```json
{ "allowedMcpServers": [{ "serverUrl": "https://mcp.example.com/*" }] }
```

A `serverName` match counts for a remote server only while the allowlist holds no `serverUrl` entries at all. After the first `serverUrl` entry appears, every remote server has to fit a URL pattern. Servers that skip the allowlist check, such as `managedMcpServers` entries, are not held to this rule.